`rate_limits` is a field that Claude Code, Anthropic's agentic coding tool for the terminal, made available to statusline scripts in version 2.1.80. It lets a statusline script display Claude.ai rate limit usage. The field covers two windows, one of 5 hours and one of 7 days, and for these windows it carries two values named `used_percentage` and `resets_at`.